A tenant walks into a housing clinic holding a subpoena, and the student on duty is unsure how to plan a response. The supervising attorney wants students to have help next time while she keeps the final say.

The `/legal-clinic:build-guide` skill in the legal-clinic plugin (anthropics/claude-for-legal repository) names a skill for this among its cross-plugin checks, which are skills from other plugins wrapped in supervision. For a housing clinic it suggests `litigation-legal:subpoena-triage` when the client brings in a subpoena, wrapped so that the student drafts the response plan and the supervisor signs off.

The same list has a suggestion for any clinic: `privacy-legal:triage`, if the student is handling any matter where personal data is shared outside the clinic.

To adopt either one, the attorney names it during the interview, and Claude records the skill, when students use it, and the supervision wrapper.